**`onUserVideoStatusChanged` in the Zoom Video SDK for Windows**

`onUserVideoStatusChanged` is the delegate callback that reports a list of users whose video status has changed. In the event-driven pattern taught by the Zoom plugin's `video-sdk/windows` skill, the handler loops over that list and re-subscribes to each user's video. As with newly joined users, the current user is skipped. `SubscribeToUser` is the skill's helper that subscribes to a user's video canvas.

```cpp
void onUserVideoStatusChanged(IZoomVideoSDKVideoHelper*,
                              IVideoSDKVector<IZoomVideoSDKUser*>* userList) override {
    IZoomVideoSDKUser* myself = sdk->getSessionInfo()->getMyself();

    for (int i = 0; i < userList->GetCount(); i++) {
        IZoomVideoSDKUser* user = userList->GetItem(i);
        if (user != myself) {
            SubscribeToUser(user);
        }
    }
}
```